**Wedia Group Before and After Claude: A Comparison**

Wedia Group provides digital asset management (DAM) solutions, software that organizes images and videos so that people can search for them. Anthropic's case study of the company reports what changed once Wedia integrated Claude into its platform to produce metadata, meaning the captions and other descriptive attributes attached to each image.

| Area | Manual tagging | With Claude |
|---|---|---|
| Time to generate metadata | Time-consuming | Reduced by 90% |
| Quality of descriptions | Inconsistent or incomplete | Significantly more accurate and detailed |
| New client images | A major bottleneck in the workflow | 20,000-30,000 processed per month |
| Ingesting a legacy image library | 6 months of manual work | 2 weeks |

The left column reflects the scale of the task. Wedia's clients, among them major enterprises and brands, produce thousands of images and videos monthly, and each one must be tagged, organized and made searchable in the DAM system. People could not tag that volume quickly or uniformly.

Two kinds of workload appear in the table. The figure of 20,000-30,000 images concerns new material that clients keep adding month after month. The drop from 6 months to 2 weeks concerns legacy libraries, the existing collections that have to be brought into the system.

One further result comes from the clients themselves and measures retrieval instead of tagging. Wedia's clients reported a 70% improvement in their ability to quickly find relevant images after the integration. The 90% and 70% figures therefore describe different things: the first is time saved in creating metadata, and the second is a client-reported gain in locating images.